**When I list a workspace's service accounts in the Claude API, can I tell what role each one has, or do I need another call per account?**

No extra call is needed. Every entry returned by the List Service Account Workspace Members endpoint (`GET /v1/organizations/workspaces/{workspace_id}/service_accounts`) carries a `workspace_role` field with that service account's role in the workspace. An entry for an account with the admin role contains these fields, among others:

```json
{
  "service_account_id": "service_account_id",
  "workspace_role": "workspace_admin"
}
```

Read `workspace_role` from each item of the response's `data` array to see who holds which role. The request must use an OAuth access token with the `org:admin` scope; an Admin API key is not accepted.